**Which Zoom plugin skills an RTMS project draws on**

Working with Zoom's live media streams involves two kinds of knowledge: how RTMS (Realtime Media Streams) itself works, and how an app learns that a stream has started or stopped. In the Zoom plugin from Anthropic's knowledge-work-plugins repository, each has its own skill. Start and stop events are received through webhooks, so the Real-Time Media Streams use case lists the `webhooks` skill for them. For comprehensive RTMS documentation it points to its primary skill, `zoom-rtms`.